**Why per-group rows can exceed organization totals**

Adding up group-level activity rows for a Claude Enterprise organization can give more than the organization's own total. A user who held two RBAC (role-based access control) groups during a UTC day is attributed to both, so the rows overlap. These per-group aggregates come from `group_by[]=rbac_group_id`, the only grouping that List User Activity accepts; any other dimension draws a 400 response. The endpoint is `GET /v1/organizations/analytics/users` in the Claude API's beta organization analytics API, and it requires a key scoped to `read:analytics`.